**If I choose Excel for a corporate-legal tabular review, I still get a CSV copy too, right?**

Right. The `tabular-review` skill, part of the `corporate-legal` plugin in Anthropic's `anthropics/claude-for-legal` repository, delivers its main output as either an `.xlsx` file or Google Sheets, and it asks the user which one to produce. Whichever you pick, it always also writes three more things: a `.csv`, a `_sources.csv` and a markdown version. The output carries a work-product header. So a team that chooses Excel ends up with the `.xlsx` file plus the `.csv`, the `_sources.csv` and the markdown, and a team that chooses Google Sheets receives those same three companions.